**From raw `zchar_t*` to the application's handler**

Before application code sees a command in the Zoom plugin's Windows Video SDK example (Anthropic's knowledge-work-plugins repository), several steps take place. A null sender or null command is ignored. Valid text is turned from `const zchar_t*` into a `std::wstring` and written to the console with the name from `sender->getUserName()`. The message handler then runs, provided one is registered. The method performing these steps is `CommandHandler::OnCommandReceived`.

```cpp
if (!sender || !command) return;
std::wstring cmdStr(command);
std::wcout << L"Command from " << sender->getUserName() 
           << L": " << cmdStr << std::endl;
if (m_callback) {
    m_callback(sender, cmdStr);
}
```